`ttl: "1h"` gives a Claude prompt cache entry a one-hour lifetime in place of the 5-minute default, and it is one of two answers to bursty traffic with idle gaps longer than the TTL. Switching to it means that re-warms (repeated `max_tokens: 0` requests that refresh the cache) can run less often. The other answer keeps the existing TTL and schedules a re-warm just under it. Neither is needed unless the gaps in traffic actually exceed the TTL.